The `content` array of the next Claude Messages API response starts with the result block of a waiting server tool, such as `web_search_tool_result`, once you have returned your client tool results. This holds for a server tool that Claude called directly. On later requests, `messages` keeps three separate entries in order: the first response with the calls, your `tool_result` user message, and the response that opens with the server tool's result.